**Q: When do hooks fire in Claude Code? Does Claude choose to call them?**

Claude doesn't decide. A hook is a shell command, HTTP request, MCP tool call, LLM prompt, or subagent that Claude Code runs on trigger, when it reaches a specific lifecycle event. Those events include:

- tool execution
- session boundaries
- prompt submission
- permission requests
- compaction

That list is a sample, not the complete set. `PostToolUse` and `SessionStart` are examples of event names. You could use a `PostToolUse` hook to run your linter after edits, or a hook that posts a Slack message when a session ends.